# How Claude Desktop sandboxes shell commands in Code sessions

Claude Desktop constrains the shell commands of a Code session with two separate sandboxes, and each one comes from its own configuration key. The network sandbox is produced by `allowedEgressHosts`, while the filesystem sandbox is produced by `allowedWorkspaceFolders`. These are values that Claude Desktop supplies, and Claude Code managed settings are able to replace the sandbox along with other policy values.

## The machine decides first

| Machine | Result |
|---|---|
| macOS | The network and filesystem sandboxes both apply. |
| Linux device or Linux SSH host | The sandboxes depend on two packages, `bubblewrap` and `socat`. If they are missing, commands run unsandboxed. |
| Windows device | Claude Code doesn't sandbox shell commands. |

## The configuration decides next

A capable machine can still end up with no sandbox. When `allowedEgressHosts` includes `*` and `allowedWorkspaceFolders` has no value, Claude Desktop enables neither of the two. A second case concerns devices that are configured by the local configuration file and nothing else. On such a device, both sandboxes can stay off if `allowedEgressHosts` is unset, or if all of its entries are objects.

## What remains without a sandbox

A third key, `blockReadsOutsideWorkingDirectories`, keeps part of its effect on Windows, on Linux machines that lack the packages, and under the `*` configuration. In those three situations it continues to confine Claude's file tools. Shell commands are a different matter: the key conceals no files from them there, and only some commands need approval.